A wedding photographer sees a large total attached to her open bookings in HubSpot and wonders whether she can treat it as this season's income. The growth-pulse skill in Anthropic's Small Business plugin says she can't. It treats deal value in the CRM as a forecast, not revenue, and its instruction to Claude is direct: "Never present weighted pipeline as money earned." Pipeline here means the open deals recorded in the CRM.

When she runs the skill, the dollar amounts on her deals stay in the forecast category. For money actually earned, growth-pulse turns to a revenue source, such as QuickBooks, which it uses for realized revenue, the number that ties to the books.